**No environments API to call before starting a Bedrock session**

Developers following the Claude API guides may look for an environments API, but Claude Managed Agents on Amazon Bedrock (beta) doesn't have one. Each new session points to its sandbox, the place where the tools run, with an Amazon Resource Name (ARN). For a sandbox inside your AWS account, supply the ARN of your AgentCore Runtime; the ARN of one of that runtime's endpoints also works. The session field that receives it is `environment_id`.